**Q: Our computers have no Claude Code managed settings yet. I'm creating them just to turn off scripts in Claude Desktop's SSH and WSL HTML previews. Any traps?**

There are two. First, set `parentSettingsBehavior` to `"merge"` alongside `disableRemotePreviewScripts` in the managed settings that you create:

```json
{
  "disableRemotePreviewScripts": true,
  "parentSettingsBehavior": "merge"
}
```

Desktop passes its own policy to Claude Code, and without `"merge"`, Claude Code ignores that policy once the computer has managed settings.

The second trap is specific to Windows. If you create a managed settings file there, users lose WSL sessions until you, the administrator, allow them.